**Sending a contact invitation in Zoom Team Chat**

To send a new contact invitation through the Zoom Team Chat API, an integration issues a POST to a user's invitations path, relative to the base URL `https://api.zoom.us/v2`:

```
POST /chat/users/{userId}/invitations
```

The partner-built Zoom plugin in anthropics/knowledge-work-plugins records this endpoint in the Team Chat reference of its `rest-api` skill. There it sits alone in the group, or tag, called Invitations, and it goes by the operation ID `sendNewContactInvitation`.